**`modules.html` and `react-native/annotated.html` (Zoom React Native Meeting SDK)**

`modules.html` is the current entrypoint to the typed reference for Zoom's React Native Meeting SDK wrapper, according to the troubleshooting notes in the partner-built Zoom plugin for Claude (anthropics/knowledge-work-plugins repository). The package README names a different page, `react-native/annotated.html`, as the place for the full API list. The plugin's notes file this under reference URL naming and say to treat it as a documentation routing inconsistency across versions.